**For our secrets inventory: which credentials are able to put charges on a linked customer's Anthropic account?**

List two kinds for Linked billing, the beta Claude Platform OAuth feature on the Claude API. The first is your app's operator service account, a non-human account in your Claude organization. No other account can bill linked customers. The second is a customer's own OAuth access token. That token counts as the operator service account, which is why it can bill at all, but its reach is narrower: a request sent with it can bill the customer it belongs to and nobody else. A token from Acme, for example, can't charge a different company that has also linked your app.